Sandbox allowlists in Claude Code can be pooled from remote settings, an MDM policy and managed settings files, which together are the admin sources. Pooling happens while the allowlist is locked, and one admin source of any rank is enough to lock it with `true`. For readable paths, the combined list is `sandbox.filesystem.allowRead`, and the lock is `sandbox.filesystem.allowManagedReadPathsOnly`. For domains, the combined list is `sandbox.network.allowedDomains` plus `WebFetch(domain:...)` allow rules, and the lock is `sandbox.network.allowManagedDomainsOnly`.

```json
{
  "sandbox": {
    "filesystem": { "allowManagedReadPathsOnly": true }
  }
}
```